**Decision guide: which validate-plugins invariant did an entry break?**

The validate-plugins action in anthropics/claude-plugins-community tests Claude plugin marketplaces against invariants, which are static rules identified by codes such as I1. The kind of problem points to the code.

**If the problem is the list of entries,** look at I1 and I2. An array `plugins[]` that is not alpha-sorted by `name` breaks I1, and a `name` value that appears twice breaks I2.

**If the problem is the description,** count its characters and check its ends. I3 sets the range at 10–2000 characters and disallows leading or trailing whitespace.

**If the text looks correct but is still flagged,** consider I10, which forbids hidden Unicode (zero-width characters, BOM, bidi controls) in `name` and `description`.

**If the name has capitals or underscores,** it breaks I11, whose pattern is `^[a-z0-9][a-z0-9-]{1,63}$`.

**If the plugin is vendored,** I8 requires that its `source` path exist and contain `.claude-plugin/plugin.json`.

**If any string under `source` holds a shell metacharacter,** the rule is I9, which covers all string fields there.

**If the repo stores one entry per file,** two more rules apply, and they apply only to such per-file repos, where the `entries-dir` input enables them. I6 requires `plugins/<x>.json` to have `.name == "x"`. I7 requires that a PR not edit the assembled `marketplace.json` directly.

By default, `warn-invariants` is `"I1 I3 I5 I8"`, so those four codes produce warnings rather than errors. Setting `fail-on-warnings`, which defaults to `false`, treats warnings as failures.